While chasing a bug last week, Priyanka switched off all hooks in her project's Claude Code settings. Since then, the custom bar showing her branch and context usage has been gone, although she never touched its script.

The `disableAllHooks` setting also affects the Claude Code status line. If it is `true` outside managed settings after settings precedence applies, Claude Code runs only a `statusLine` that comes from managed settings. With no managed `statusLine`, the status line is disabled entirely, which matches what Priyanka sees.

To re-enable it, she finds the file that sets `disableAllHooks` and either removes the setting or sets it to `false` in that same file:

```json
{
  "disableAllHooks": false
}
```

If the bar remains blank afterward, the other usual checks apply, such as whether the script is executable and prints to stdout.